Local MCP servers can be used with Claude Desktop, Anthropic's desktop app for Claude. MCP is an open standard, and Claude Desktop works with servers built on it that run locally. The Claude Help Center has an introductory article on the subject, "Getting Started with Local MCP Servers on Claude Desktop," which is listed in the Desktop extensions group of the Claude Desktop collection.